How high should a call cap, task timeout or token limit be for a Claude API workload? It should sit above what healthy tasks need, and the eval should confirm the choice. Before settling on a number, find out how many tasks it would have cut short and how many of those had reached a right answer. Both counts come from applying the candidate limit to the application's recorded tasks.